**We were about to build our own sandbox and event stream for a Claude agent. Does Anthropic host that part, or is it all on us?**

Anthropic hosts it. Claude Managed Agents launched in beta on April 8, 2026 as a fully managed agent harness, the surrounding system that runs Claude as an autonomous agent. It came with secure sandboxing, built-in tools, and streaming through server-sent events, which covers both pieces you planned to write. The workflow ran through the API: you created agents, configured containers, and ran sessions. At launch, every Claude Managed Agents endpoint required the `managed-agents-2026-04-01` beta header, so the calls that create an agent needed it just as the calls that run a session did.